**Checklist: changing an agent's model when the app relies on mid-session system context**

Switching the model behind an agent in Claude Managed Agents (beta) can affect one feature in particular, the `system.message` event. Work through these checks before the change.

1. **Find out whether the app sends `system.message`.** This event appends system-level context to a session, taking effect for the current turn and remaining for later ones. In code it resembles a `user.message`: it sits in the `events` array of a SendEvents body and has `type: "system.message"`.

2. **Compare the target model with the support list.**

| Family | Supports `system.message` |
|---|---|
| Claude Fable | 5.2, 5.1, 5 |
| Claude Mythos | 5.2, 5.1, 5 |
| Claude Opus | 4.8 and later |
| Claude Sonnet | 5.5 and later; Claude Sonnet 5 does not |
| Claude Haiku | 5.5 |

A move from Claude Opus 4.8 to Claude Sonnet 5.5 keeps the feature, and a move to Claude Sonnet 5 loses it.

3. **Look at the primary model.** Support is checked against the agent's primary model only, so that is the model to look up in the table.

4. **Prepare for a conflict on the update itself.** Agents are changed with `client.beta.agents.update` in Python and TypeScript, or `client.Beta.Agents.Update` in Go. An update made with a stale `version` is a typical cause of HTTP 409 `conflict_error`, the error for a request that conflicts with the resource's current state.

5. **Branch on the status code.** The migration script should recognize that conflict by testing for status 409. It should never match on the error's `message`, whose wording can change.